**Get Slack Workspace (Claude Tag API, beta)**

```
GET /v1/organizations/claude_tag/slack_workspaces/{id}
```

Get Slack Workspace returns one Slack workspace with its Claude Tag settings. Without options, `settings` holds what the workspace stores, and null means the setting is not set there and is inherited. With `include_inherited=true`, `settings` holds the values that apply after the organization's Slack defaults are accounted for, and the request fails with 503 if a settings level could not be read. In both modes, `sources` names the settings level behind each value.